**Q&A: X Ads - Automations.app, a plugin on the Claude marketplace**

**Q: I run ads on X (formerly Twitter) and saw something called "X Ads - Automations.app" for Claude. What is it, and will it go in and change my campaigns?**

X Ads - Automations.app is a plugin listed on the Claude marketplace, where it can be installed through an "Add to Claude" button. It bundles 12 skills for X Ads, also known as Twitter Ads. Each skill is a named set of instructions for one kind of advertising task. According to the listing, these skills are read-only, so they are not presented as a way to edit campaigns. The listing names seven areas of coverage: campaign planning, delivery, creative, audiences, conversion tracking, attribution and optimization.

**Q: Skill names in the X Ads - Automations.app plugin?**

The marketplace listing for X Ads - Automations.app says the plugin has 12 skills. Six of them are `x-ads-attribution`, `x-ads-audience-review`, `x-ads-budget-pacing`, `x-ads-campaign-plan`, `x-ads-conversion-qa` and `x-ads-creative-brief`. These six names all begin with the prefix `x-ads-`, followed by the job the skill handles. In order, they deal with setting attributed results beside observed ones, reviewing targeting, projecting spend, linking business goals to metrics, checking conversion events and drafting ad creative. All of the plugin's skills are described as read-only.

**Q: Our X dashboard and our CRM never report the same conversion numbers. I assume the attribution skill in X Ads - Automations.app just picks one of them as the real figure?**

No, it shows both. The `x-ads-attribution` skill in the X Ads - Automations.app plugin instructs Claude to display the conversions that X attributes as well as the results observed on the site or in the CRM. Its format is a side-by-side ledger, and the skill lists ten items for that ledger to cover: dates, currency, event, date basis, click/view windows, models, coverage, deduplication, revenue and maturity. With those items lined up, a reader can check, for example, whether the two sets of numbers use the same date basis or count the same event.

**Q: I'm new to this and want to try new keywords and a new look-alike audience together. Would the audience review skill in X Ads - Automations.app go along with changing both at once?**

That plan runs against its method. In the X Ads - Automations.app plugin, the `x-ads-audience-review` skill tells Claude to do two things: define a baseline, then test one targeting lever at a time. A lever here means a single targeting setting, and the baseline is the reference point that a test is compared against. Applied to your case, you would establish the baseline first, test the new keywords alone, and test the look-alike audience as a separate step.

**Q: Coming from years of Google Search campaigns. My understanding is that I shouldn't treat X keywords like match types, and that follower look-alikes aren't necessarily an account's actual followers. Does the X Ads - Automations.app plugin see it that way?**

Yes on both points. The `x-ads-audience-review` skill in the X Ads - Automations.app plugin says: "Use X keywords as signals, not Google Search query match types." It follows with: "Treat follower look-alikes as similar audiences, not guaranteed followers." Under this skill's guidance, Claude is to read a keyword on X as a targeting signal, leaving aside the query-matching logic of Google Search. Likewise, a follower look-alike audience is handled as a group of similar people, with no guarantee that its members are followers.

**Q: How does the X Ads - Automations.app plugin estimate where my spend will land by the end?**

Its `x-ads-budget-pacing` skill works from actual spend and the number of eligible days that have elapsed. The base-case projection of end spend is average daily spend × remaining eligible days + to-date spend. As an illustration, suppose a campaign has spent $1,000 so far, averages $100 per day and has 20 eligible days left. The projection is $100 × 20 + $1,000, which comes to $3,000. The skill also compares required daily spend with recent delivery, which sets the daily amount still needed against what the campaign has lately delivered.

**Q: My boss wants "more awareness" from one X campaign and "more traffic" from another, and I honestly don't know what to measure. Does X Ads - Automations.app help with that?**

That is the job of `x-ads-campaign-plan`, one of the skills in the X Ads - Automations.app plugin. It maps a business outcome to a measurable result. For an awareness goal, the skill uses CPM (cost per thousand impressions) together with reach and frequency, where those figures are available. For a traffic goal, it turns to link clicks and downstream sessions, meaning the sessions that follow the click. Your first campaign would therefore be measured on CPM plus any available reach/frequency data, and your second on link clicks and downstream sessions.

**Q: What does the conversion QA skill in X Ads - Automations.app actually check?**

The skill, named `x-ads-conversion-qa`, begins with confirmation. It directs Claude to verify four details: the event name, the account, the intended trigger, and the first and last observed occurrence of the event. These details are to be drawn from sanitized summaries. Next comes a comparison, in which confirmed business events are set against the events that the platform reports. The skill specifies matched dates for this step, so both sides cover the same period. Like the rest of the X Ads - Automations.app plugin, it is listed as read-only.

**Q: Am I right that the creative skill in X Ads - Automations.app builds its ad claims from material I supply, instead of starting from nothing? And how many versions do I get?**

You are right. The `x-ads-creative-brief` skill in the X Ads - Automations.app plugin tells Claude to pull four elements out of provided sources: a supported benefit, a proof point, an action and the offer terms. It then has Claude draft three distinct hooks, and each hook carries exactly one CTA, or call to action. When the ad is a video, the skill also calls for sound-off captions, which are captions for people watching without audio.